**Getting a change ready to submit to terraform-provider-anthropic**

Before proposing a change to the Anthropic Terraform provider, a contributor confirms that every test in the suite passes. Earlier in the work, they fork anthropics/terraform-provider-anthropic, branch from main, write the change in the project's code style, and add or update tests where appropriate. Documentation needs updating when public APIs or user-facing behavior are affected. The last step is the pull request itself, which should clearly explain both what changed and the motivation behind it.